**Valid for the API, but Claude may keep waiting**

An application streamed all of a job's output to Claude through running results, and the job has now ended. Closing the async tool call with no text at all passes the Claude API's checks. Claude, however, might react by calling `wait` for output that isn't coming. A single brief sentence, such as `Job 12 has finished.`, is the advised ending. It goes in the `content` of the call's final result, in place of an empty `completed` result.